# Design note: an activity indicator for a Managed Agents session on Amazon Bedrock

**Goal.** Show what the agent is doing, using the session event stream of the beta Claude API on Amazon Bedrock.

**Primary state.** The main label follows the four session status events:

- `session.status_running` shows "Working", because the agent is active.
- `session.status_idle` shows "Waiting for you", because the agent has paused for user input.
- `session.status_rescheduled` shows "Recovering", because the session is coming back from an error state and is rescheduled for execution.
- `session.status_terminated` shows "Ended". We avoid "Done" because termination can result from an error as well as from completion.

**Thinking indicator.** We request previews with `event_deltas[]=agent.thinking`. That preview is start-only: it signals that extended thinking has begun, and the `agent.thinking` event concludes it. The indicator turns on at the start signal and off at the event. It also turns off at a terminal `span.model_request_end`, which closes the preview when a model request ends early. We build no panel for reasoning text, since `agent.thinking` is a progress signal holding only `type`, `id` and `processed_at`.

**Reply text.** Adding `event_deltas[]=agent.message` streams `content_delta` fragments, which fill the reply area until the final event arrives with the complete content.

**Timeline marker.** An `agent.thread_context_compacted` event indicates that context compaction, meaning summarization, occurred during the session. We draw a small "Context summarized" marker at its `processed_at` time, which records when the compaction was processed.